# Briefing: The Platforms Behind the alts-brief Skill

Anthropic's Claude for Financial Advisors plugin includes alts-brief, a skill that assembles a pre-meeting view of a client's alternative investments ("alts") from connected third-party platforms. Each platform has a defined role.

| Platform | Step 1: alts book | Step 2: liquid book and IPS target |
| :-- | :-- | :-- |
| iCapital | Yes | No |
| CAIS | Yes | No |
| Addepar | Yes | Yes |
| Orion Connect | No | Yes |
| Envestnet | No | Yes |

The alts book consists of positions, net asset value (NAV) versus commitment, called and unfunded amounts, contributions, distributions, subscriptions, redemptions, lockups, and IRR, TVPI, DPI and RVPI as the platform itself reports them. IPS stands for investment policy statement.

Since the two steps touch different systems and share no state, the skill has Claude run them at the same time. A missing source weakens its own section of the brief and leaves the other intact. Claude is also told to explain up front what it is collecting and why, so that a slow pull is not mistaken for a hang.

All five platforms are sent a `source-extract` subagent read on every run, whatever they are expected to hold. The single exception arises when Claude's tool search finds tools for more than one liquid-book platform: those Step 2 reads are held until the advisor answers a book-of-record question, while the rest go out in the first message. An advisor may also ask for an alts platform beyond the five. That platform gets its own dispatch in the same message, uses Step 1's schema and is named in the brief's Sources line.